Admins who want organization members to use a verified device when reaching local Claude Code sessions remotely gained that option on June 25, 2026. Anthropic announced it that day, in beta, for organizations on the Team and Enterprise plans. The requirement applies to Remote Control in Claude Code, which covers viewing and steering local sessions remotely, and the feature that imposes it is called Trusted Devices.